**Q: Which documents does an earnings update have to cite under Anthropic's earnings-analysis skill?**

The `earnings-analysis` skill in `anthropics/financial-services` lists six sources to cite in every earnings update:

1. The earnings release is cited with its date and URL.
2. The 10-Q filing is cited with its filing date and an EDGAR link.
3. The earnings call transcript is cited with its date.
4. The investor presentation or supplemental materials are cited if available.
5. The consensus estimates source, such as Bloomberg or FactSet, is cited with a date.
6. Prior guidance is cited from the previous quarter's materials.

Only the investor presentation or supplemental materials carry the "if available" condition.